Every time Jonas starts a new AI conversation about his chemistry coursework, he retypes the same background: second year, shaky on thermodynamics, aiming to pass the spring exams. He forgets a different detail each time and is tired of the repetition.

Claude Academy's AI Fluency for Students course has learners create a personal learning context document for this purpose. It is a reusable record of the learner's context and goals that guides future AI collaborations. Jonas prepares it by first reflecting on his academic context, his learning style and challenges, and his AI experience and goals. The course attaches a warning to the exercise: always be careful when sharing information with an AI or any computer system, and protect your own privacy and the privacy of others.